**We're building our own sales product. How would we embed Claude, and what controls do the agents get?**

Anthropic's Claude for sales page says you can embed Claude in a sales platform or product through the API and the Agent SDK. For integration, MCP connects Claude to CRM, engagement and conversation-intelligence workflows. To run work in parallel, you can build specialized subagents for tasks such as account enrichment, call scoring and outreach drafting. On controls, the agents can run in sandboxed containers with credential isolation, network controls and audit logging, supported by the SDK.